During a site visit, a landscaper's estimator jotted down a 25% deposit for a patio job. The landscaper has asked for 50% up front on every proposal she has sent, and she would want to know before a draft with the lower figure reaches the homeowner.

The proposal-builder skill in Anthropic's small-business plugin has a rule for this in its pricing method: flag terms weaker than the owner's usual ones. Claude is told to take the owner's standard terms from past proposals, and the method uses these same figures as its example. If the standard is a 50% deposit and this proposal says 25%, "that is worth saying out loud before it goes to the customer."

The timing matters in the instruction: the flag comes before the proposal is sent, while the landscaper can still review the term.